**Closing a matter in the litigation-legal plugin wipes its folder, right? I should back it up first?**

No, closing does not delete anything. In Anthropic's litigation-legal plugin, `/litigation-legal:matter-workspace close <slug>` archives the matter. Claude moves `matters/<slug>/` to `matters/_archived/<slug>/`, both under `~/.claude/plugins/config/claude-for-legal/litigation-legal/`, and records the close date in that matter's `history.md`. The `matter-workspace` skill says of the archive step "never delete," and its notes state that "Archiving is not deletion." Closed matters stay readable for retention and conflicts purposes, although they are no longer active.